**Streaming and compaction with the tool runner**

*My Claude agent runs long and shows output live. Does the SDK tool runner stream, and can it compact the conversation?*

It supports both. The tool runner is the beta SDK helper that drives Claude's tool-calling loop, and neither streaming nor compaction, which shrinks a long conversation's context, is a reason to leave it.

One way to compact is server-side compaction. Enable the beta `compact-2026-01-12` and add a `compact_20260112` edit in `context_management`. Watch the punctuation: the beta name has hyphens throughout, while the edit name uses an underscore and an unbroken date. The runner can also compact at a moment you choose, through separate methods that need a different beta, `compact-2026-09-04`.